**MCP server declaration for workload authorization grants**

Workload authorization grants (beta) in self-hosted Claude Managed Agents let the server trade a signed, short-lived JWT for an agent's OAuth access token. They place specific requirements on how the MCP server is declared. The declaration belongs on the agent, not on the session. It includes the MCP server's toolset and its exact URL, and it has no `auth` field.